A developer of a trip-planning chat app saves only the visible text of each assistant reply. She also spotted a block full of unreadable characters in the responses and filtered it out as noise before sending the history back.

That block is advice from the advisor tool, a beta feature of the Claude Messages API (header `advisor-tool-2026-03-01`) through which an executor model consults a stronger advisor model. In multi-turn conversations, the full assistant content goes back in later requests, with every `advisor_tool_result` block left verbatim.

An advisor such as `claude-opus-5-6` returns the encrypted variant, `advisor_redacted_result`. On the next request, the server decrypts it and renders the advice into the executor's prompt. Round-tripping works identically whichever advisor model is configured, so one line of Python SDK code covers it:

```python
messages.append({"role": "assistant", "content": response.content})
```